**Reference: citation tags in the saas-msa-review skill**

The saas-msa-review skill belongs to the commercial-legal (Commercial Counsel) plugin in the GitHub repository anthropics/claude-for-legal. It guides reviews of SaaS subscription agreements, with attention to auto-renewal mechanics, price escalation, data portability, uptime SLAs and subprocessor rights. Whenever such a review cites a statute, regulation or case, the skill requires a tag showing where the citation came from.

| Tag | Origin of the citation |
|---|---|
| `[Westlaw]`, `[statute / regulator site]`, or the MCP tool name | Retrieved from a legal research connector |
| `[web search — verify]` | Found by web search |
| `[model knowledge — verify]` | Recalled from training data |
| `[user provided]` | Taken from the counterparty draft or house files |

The two tags containing `verify` mark citations with a higher fabrication risk, and reviewers should check those first. Tags are never to be stripped or collapsed.

A companion rule, "No silent supplement," limits when Claude may reach for the weaker sources. If Westlaw or the firm's research platform, whichever is configured, yields few or no results on a statutory override (an auto-renewal statute, a data-portability mandate, a consumer-protection rule), Claude must say what was found and stop, without topping up from the web or model knowledge unasked. It tells the user how many results the tool returned and offers four ways forward: a broader query, a different research tool, a web search, or flagging the point as unverified and stopping. Web results carry the `[web search — verify]` tag and should be checked against a primary source before being relied on. A lawyer makes the call on accepting lower-confidence sources.